When answers run longer than your product wants, showing the model what a suitably concise reply looks like tends to be more effective than listing things to avoid or supplying samples of bad output. This holds for Claude Opus 4.8, whose verbosity can also be reduced by adding a direct line to the prompt:

```text
Provide concise, focused responses. Skip non-essential context, and keep examples minimal.
```